Checking whether a Claude model accepts the code execution tool is easy to get wrong, because the Models API field with the shorter name answers a different question. The top-level `capabilities.code_execution` reports whether code can call a request's other tools. Acceptance of the tool itself got its own field on October 6, 2026, inside the newly added server tools object, and the path to read is `capabilities.server_tools.code_execution`.